**Delegating billing without making someone an Owner**

A finance team in a Claude Enterprise organization may need to handle billing while having no reason to hold the Owner role. A custom role, for example one named "Finance," can hand over just that area, and the same approach works for user management or privacy settings. If an organization skips this optional step, its roles carry no administrative access and Owners and Primary Owners keep all administration. The feature that provides this delegation is called admin permissions.